**A help-desk macro that fits only half the tickets**

The internal IT desk at a textbook publisher answers every "I can't connect our cloud account" ticket with "ask your admin". Some tickets bounce back, since two different permission messages are involved.

Claude Platform's Verification Portal treats them separately:

- **"Admin access needed":** check that you're signed in to the organization that you want to link from, and open the portal in the right one if not. If you have a role that can link accounts, click **Try again**. Otherwise, ask someone with that role to link the account.
- **"You have view-only access here":** ask an admin of all the organizations that are linked to yours in the portal, or contact Anthropic support. Don't switch organizations to get the **Link account** button, because you can't move the link afterward.